Data spread across five places, logs and metrics gathered by hand, and reports landing on engineers who did not always own the affected service: these conditions often stretched customer incident triage into a multi-day exchange at the speech-AI company Deepgram. According to Anthropic's case study, Deepgram cut that triage to minutes by using Claude, and the process now yields root causes that have been verified.